**Swapping a wildcard for named repos only shrinks access. Surely that's allowed in a restricted org?**

*Our Claude Tag Bundle has `acme-labs/*`, and I want to drop one repository from it.*

No, that swap isn't available to organizations with restricted changes, a group that includes organizations storing data outside the US. In a Claude Tag Bundle, an `owner/*` entry covers every repository that Claude's GitHub App reaches in that GitHub organization. Removing one covered repository means replacing the wildcard with the repositories you want to keep, and that replacement counts as adding them. Adding repositories is exactly what a restricted organization can't do. Where the swap is allowed, it has a side effect: the list stops covering repositories that the GitHub App reaches later. The Claude Tag API is in beta, for Claude Enterprise organizations only.